**Claude Desktop 19.56994.0 and the WSL policy check**

Claude Desktop 19.56994.0 or later repeats the policy status check during a Code session in WSL (Windows Subsystem for Linux). The check first runs when Claude Code starts in WSL, asking whether Claude Code applies the organization's Claude Desktop policy values. If Claude Code answers no, these versions ask again after each turn. The check at startup has a lower requirement, Claude Desktop 18.19841.0 or later.